The operations lead at a regional theater company manages how her staff's shared knowledge is organized and who can reach it. Before her team links its Tana workspace to Claude, she wants to see whether the connection includes tools beyond reading notes, such as ones for structure, sharing or approvals.

It does. The Tana listing in the Claude marketplace includes tools in three further groups. For types, spaces and sharing there are getTypes, manageTypes, manageSpace, manageAccess and getShareLink. For proposals there are listProposals and approveProposals. For creating agents and skills there are createAgent and createSkill. These names appear in the Tools list on the listing's page at claude.com/marketplace/plugins/tana, where she can review them before choosing Add to Claude.